**Q: How can I tell whether Claude really adapts to different readers or just swaps in simpler words?**

Run a versatility test. Pick a topic you know well, then ask Claude (or another AI assistant) to explain it three different ways in a single response:

1. for a customer who knows nothing about your service
2. for a potential business partner
3. for a new employee you're onboarding

Read the three versions next to each other and ask whether the shifts in audience actually landed. If the explanations are the same apart from vocabulary, the adaptation was shallow. Decide which version was strongest, and write down what you noticed. Using a subject from your own business matters here, because you already know what each of those three people would need to hear.